No pause allowed: when that constraint applies to a Claude API application, the summary of older turns has to be produced in the background. Two approaches can do so. One is a self-built summarizer, handled in the developer's own code. The other, and the server-side choice for this case, is compaction on demand (beta). Compaction at a token threshold (beta) is unsuitable, because it executes as part of the request that hits the token trigger.